**Why a successful request says little about the state of a customer-managed key**

A developer who sees normal responses from a Claude Platform workspace might conclude that its encryption key is healthy. That conclusion can be up to an hour out of date. With a customer-managed key (CMEK), Anthropic encrypts your data using a key held in your own AWS KMS, Google Cloud KMS or Azure Key Vault. Access to CMEK comes through Enterprise Frontier Safeguards, which is in beta, or Enterprise Data Controls.

Both kinds of key trouble can start quietly. After someone revokes or disables a key that has taken effect on the workspace, requests may go on succeeding for as long as an hour before they fail. When the key management service becomes unreachable, the same window of up to an hour applies, followed by failures.

The signals that arrive during or after that window differ by cause:

- **Revoked or disabled key.** Anthropic usually sends an email. On Claude Platform it goes to the organization members who can manage encryption keys. On Claude Platform on AWS and on Claude Models on Google Cloud (Anthropic managed), it usually goes instead to the person who completed the organization's setup.
- **Unreachable service.** Nobody is told. Once failures begin, the Messages API answers with a 503 status and the code `cmek_key_unreachable`, and those requests can be retried.

Identifying the cause matters because each one has its own repair. A revoked or disabled key has to be re-enabled, or Anthropic's access to it restored. An unreachable key management service needs access to the service itself restored.